Citations lets Claude point to the exact document text behind its claims, and the feature works on three Amazon platforms: Amazon Bedrock, Amazon Bedrock (bedrock-runtime) and Claude Platform on AWS. Each of them lists citations as available through the Messages API, and in each case the support covers all models.